**Reading the values on a project tag key's list**

To see which values a given project tag key holds on its list, a Claude API caller supplies the key's ID and requests its `values` path. Sorting follows the lower-case form of each value, unlike the listing of the tag keys themselves, which runs newest first. The beta Organization endpoint that serves this request is List Project Tag Values:

```
GET /v1/organizations/apps/project_tag_keys/{project_tag_key_id}/values
```